**Why a user's agent, port, or X11 forwarding doesn't reach a Claude Desktop SSH session**

A user whose SSH config turns on agent, port, or X11 forwarding won't get it on the connection that Claude Desktop opens to run Claude Code remotely. Desktop keeps seven settings off there regardless of the config: `ForwardAgent`, `ForwardX11`, `LocalForward`, `RemoteForward`, `DynamicForward`, `Tunnel`, and `GSSAPIDelegateCredentials`. Starting with v4.16336.0, the same holds for Desktop's terminal and for `!` commands. Administrators should still review setups with a jump host, an `ssh`-running `ProxyCommand`, or a shared connection (`ControlMaster` with `ControlPath`), which are among the cases where the user's config controls some or all forwarding.